**Scope of the egress policy finishing step**

The procedure that finishes the egress policy for a Claude Enterprise MCP tunnel's forward proxy is conditional. It is meant for a tunnel stack that is already running and whose Helm chart egress policy had the forward proxy added under `mcpServers`. For such a stack, the procedure is a second change that removes the pods' direct route to Anthropic, made only after a check shows that each pod uses the forward proxy.